A skill or plugin that a Claude Enterprise organization already uses can remain unscanned after scanning is enabled. It goes on working in its existing version until someone uploads a replacement, edits it, or a sync brings in a newer one, and only that next version gets checked. Enabling skill and plugin security scanning, the feature that looks for signs of misuse, starts no scan of what the organization already had.